**Q: What's the shortest correct way to request adaptive thinking from Claude in Java, including the import?**

**A:** Import `com.anthropic.models.messages.ThinkingConfigAdaptive`, build one, and pass it straight to `.thinking(...)`. In the Claude API Java SDK, `MessageCreateParams.Builder` has an overload that takes a `ThinkingConfigAdaptive` directly, so you never convert it into a union type by hand.

```java
import com.anthropic.models.messages.MessageCreateParams;
import com.anthropic.models.messages.ThinkingConfigAdaptive;

MessageCreateParams params = MessageCreateParams.builder()
    .model("claude-opus-5-6")
    .maxTokens(16000L)
    .thinking(ThinkingConfigAdaptive.builder().build())
    .addUserMessage("Plan the steps to reverse a linked list.")
    .build();
```

Send those params with `client.messages().create(params)`. Adaptive thinking is the mode in which Claude chooses when and how much to think, and it is the recommended one for Claude 4.6+ models. On Claude Opus 5.6, shown here, thinking is always on, so omitting the line is equivalent.